**Can pieces of a throwaway Claude artifact end up in a permanent tool? I vaguely remember a survey example.**

Yes, and you remember correctly. Kevin Martin describes the case in "How the Claude Code team uses Artifacts," dated December 16, 2026. A user researcher built an artifact, the term for anything Claude makes for you, to explore free-text survey answers. It began as a snapshot. Two parts of it proved worth keeping, the topic list and the filters, and the next day those moved into the team's permanent research tool. Martin uses the story to support his advice about ephemeral artifacts, the short-lived kind that nobody maintains: before discarding one, check whether its prompt or layout deserves to be saved.